`option.OpenTelemetryContentModeContent` is a content mode value for OpenTelemetry traces in the Anthropic Go SDK. It is applied by passing it to the client option `option.WithOpenTelemetryTracesContentMode(...)`, and that option in turn goes to `anthropic.NewClient`. The content mode therefore becomes part of the client's configuration when the client is built.

```go
client := anthropic.NewClient(
    option.WithOpenTelemetryTracesContentMode(option.OpenTelemetryContentModeContent),
)
```